**One cent becomes forty**

On Claude Sonnet 5.5, a turn served from the cache cost $0.010 USD and one particular turn cost $0.40 USD; Claude Opus 5.5 showed $0.020 against $0.80. Claude Fable 5.1 went from $0.026 to $2.01, and Claude Haiku 5.5, at its long context prices, from $0.005 to $0.10. Anthropic measured these at list prices on October 21, 2026, with prompts slightly above 100,000 tokens and `max_tokens` set to 16. The expensive turn was the first Messages API request to add a turn with the 1-hour prompt cache duration after 5-minute caching.